Marcus looks after software for a chain of fitness studios. The finance lead has asked to add a billing plugin to Claude for their GoHighLevel account, and Marcus wants to note in his setup records which outside service the plugin talks to.

The plugin is Invoices & Payments for GoHighLevel, made by MakeBox and listed in the Claude plugin marketplace. Its "What's included" list names one connector, the component that links the plugin to an outside server. That connector is called Makebox Ghl, and it connects to this address:

```
mcp.makebox.ai
```

The same list shows the plugin's skills, such as check-unpaid-invoices and send-invoice, alongside the connector. For his records, Marcus can write down that the Makebox Ghl connector comes with Invoices & Payments for GoHighLevel and that its endpoint is mcp.makebox.ai.